Teachers using a lesson-planning tool report that the typing indicator sometimes stays on long after the assistant has finished. Malik, who looks after the tool, has added a timer that hides the indicator after a delay. The tool is built on the Claude Agent SDK and renders replies from stream events, the raw API events delivered when partial messages are enabled.

The symptom matches older behavior. Before Claude Code v2.1.290, a stream cut off mid-message, for example by an interrupted turn or a dropped connection, could end the turn without `message_stop`. A reply rendered from stream events could then stay shown as in progress.

The fix is to update the SDK. The TypeScript Agent SDK bundles Claude Code v2.1.290 or later from v0.3.290, and the Python Agent SDK does so from v0.2.164. From those versions, a cut message's `message_stop` arrives before the turn ends.